# Test plan for the promotion stage of a plugin pipeline

These cases exercise a CI job that releases builds through the Plugins API, which is available to Claude Enterprise organizations only. The plugin is already pinned, meaning uploads are stored without being served until the job promotes them. The job reads scan results from `GET /v1/organizations/plugins/{plugin_id}/versions/{version}`.

| Simulated response | Expected behavior |
| --- | --- |
| `content_scan` is `null` | No scan exists, so the job does not poll and may promote the build. |
| `status` is `processing` twice, then `completed` with `pass` | The job waits 30 seconds between reads, then promotes. |
| `status` never leaves `processing` | The job stops at its own deadline, such as 15 minutes, and does not promote. |
| `completed` with `warn` | The job may promote. |
| `completed` with `fail` or `unknown`, or `errored` | The job skips promotion in this run and saves the version's ID. It still runs the step that sets the served version. |
| The upload returns a `5xx`, or no response arrives | The job goes through the failed-upload procedure before any resend. |

Three notes support the table.

**Deadline.** Most scans finish in about 1–2 minutes, but the API imposes no time limit. The third case hangs forever unless the job enforces one.

**Ordering.** Assert that the plugin's `latest_version_id` is recorded before the call to `POST /v1/organizations/plugins/{plugin_id}/versions`.

**Changing verdicts.** A failed scan that someone allowed in claude.ai can be reported as `warn`, and such a version can be served and promoted like any other `warn`. Add a case in which that allowance ends. The API then returns the verdict of the newest completed scan, and members lose a served version that reads `fail` or `unknown`. Allowing a version that already reads `warn` should leave `content_scan` unchanged.